# Comparing Zoom's API families: main REST, Phone, Contact Center and Video SDK

Zoom does not apply a single set of rate limits to every product. The "Rate Limiting Strategy" guide in the Zoom plugin of Anthropic's knowledge-work-plugins repository gives separate tables for the main REST API, the Zoom Phone API and the Zoom Contact Center API. Each table sorts endpoints into categories, such as Light, Medium, Heavy and Resource-Intensive. Business+ means Business, Education, Enterprise and Partners accounts.

**Phone and Contact Center, per second.** These two APIs have identical per-second figures. Pro accounts get 20/sec for Light, 10/sec for Medium and 5/sec for Heavy. Business+ accounts get double that: 40/sec, 20/sec and 10/sec.

**Resource-Intensive calls.** The Phone table lists 5/min on Pro and 10/min on Business+. The Contact Center table has no Resource-Intensive row, but it notes that the Heavy daily limit is shared with Resource-Intensive APIs. The main REST API allows 10/min on Pro and 20/min on Business+, and 10/min with 30,000/day on Free.

**Heavy calls and the shared daily total.**

| API | Pro | Business+ |
|---|---|---|
| Main REST | 10/sec, 30,000/day shared | 40/sec, 60,000/day shared |
| Phone | 5/sec, 15,000/day shared | 10/sec, 30,000/day shared |
| Contact Center | 5/sec, 15,000/day shared | 10/sec, 30,000/day shared |

"Shared" means that Heavy and Resource-Intensive requests count against the same daily number. On Free, the main REST API allows Heavy calls at 1/sec and 1,000/day.

**Video SDK accounts.** The guide maps Video SDK plans onto the existing tiers rather than giving them figures of their own. Pay As You Go, which is deprecated, and Annual Prepay Monthly Usage use Pro limits. All other Video SDK plans use Business+ limits.